Half the numbers on a sales operations manager's prospect list turn out to be wrong, checking them costs money, and her reps lose mornings to research. She wonders how far AI has moved these problems elsewhere. Cox Communications, the US broadband provider, offers one measured example. The Claude case study of June 29, 2026 reported that, with Claude, Cox cut the cost of validating and enriching sales leads by 86%. Accuracy rose from 18% to 97%. The prep that a seller does before a sales call dropped from hours to minutes. These are the results reported for Cox, and they give her three things to compare in her own team: lead validation and enrichment cost, accuracy, and prep time before a call.